A vendor writes to a restaurant chain claiming unpaid invoices. The chain's counsel believes the vendor actually owes money for spoiled deliveries, and she wants her reply to press that claim rather than merely deny theirs.

That reply is a counter-demand, and the litigation-legal plugin in Anthropic's anthropics/claude-for-legal repository treats it as outbound work. When the response to an inbound demand is itself an outbound demand, the triage (the plugin's analysis of the incoming letter) hands off, pre-populated, to this command:

```
/demand-intake
```

The outbound demand lives in `demand-letters/`, the folder for demands the company sends, which the plugin keeps separate from `inbound/`, the folder for correspondence it receives. A cross-link points from the outbound demand back to the inbound folder, so her counter-demand stays connected to the vendor's original letter.